**I'm pretty new to Zoom Apps. My app opens in the Zoom client but the panel is just blank, and I don't know what to poke at. Is there a quick checklist I can run through?**

There is a 60-second blank panel triage in the Zoom Apps SDK 5-Minute Preflight Runbook from the partner-built Zoom plugin (anthropics/knowledge-work-plugins). It has five checks:

1. The app URL uses HTTPS and is reachable directly in a browser.
2. The exact host is allowlisted in Marketplace, including subdomain differences.
3. There is no redirect loop, which shows up as repeated 30x responses in the network tab.
4. CSP and X-Frame-Options headers do not block Zoom's embedded browser.
5. The local tunnel URL in the app config matches the currently active tunnel.